Feature variant reporting in Claude for M365, Anthropic's add-ins for Office apps, tells Anthropic which variants of features the add-in showed. In every deployment, the add-in sends a usage event for each feature variant it showed. With a Claude account sign-in there is a second path: the add-in also sends each variant it showed directly to Anthropic, together with the organization ID.